`workspaces` is the required parameter that sets which of an organization's workspaces a Claude API telemetry destination (beta, for OpenTelemetry export) covers. It takes one of three forms: every workspace, only the workspaces on a list, or every workspace apart from those on a list. The first form uses `type: "all"` and does not accept `workspace_ids`. Setting `all` in an update empties the destination's workspace list.

```json
{"workspaces": {"type": "all"}}
```